**Q: I've used redaction tools before where the originals were gone for good. After Redacta has processed a piece of text, can I get the real names and numbers back?**

You can. Redacta, a plugin on the Claude marketplace, pseudonymises text by replacing patient identifiers and personal data with labelled tokens, and its listing describes the process as "fully reversible via a token map". The token map is what links the tokens to the values they replaced, which lets the original identifiers be restored. Restoring is part of the plugin's stated purpose: "Pseudonymise patient identifiers and PII in text, and restore them". PII stands for personally identifiable information. Redacta's tools include `redact` and `reinstate`, along with `self_check`.